**Troubleshooting Claude Cowork: startup messages, stopped tasks, and missing files**

Claude Cowork runs multi-step tasks on a user's behalf on paid Claude plans. The entries below cover three situations that can look like failures.

**Symptom: "Setting up Claude's workspace" appears at startup.**
This is expected behavior. Cowork is updating itself to the most recent version so that fixes and improvements are applied.

**Symptom: Claude stopped working partway through a task.**
First work out whether the session was local or in the cloud.

- *Local session.* On Pro, Max, and Ultra plans, these are tasks you started on your computer before October 6. A local session depends on the Claude Desktop app staying open for the entire task. Think back over whether you closed the app or whether the computer went to sleep, because either event may have ended the session.
- *Cloud session.* These sessions continue in the background. Open the session from any surface to see how far it has gotten. Cloud sessions live with your Claude account and follow you across desktop, web, and mobile.

**Symptom: The task finished, but the files aren't where you expected.**
Make two checks:

1. Confirm that you granted Claude the file access permissions the task needed. Claude can only read and write files in folders you've connected.
2. Reread what Claude reported when it completed the task, and look in the output location it specified.